`auth["type"]` picks the kind of credential that `client.beta.vaults.credentials.create` adds to a vault, an end user's credential collection in Claude Managed Agents (beta). The Python SDK call also takes `vault_id` and `display_name`; here `vault` is a previously created vault:

```python
bearer_credential = client.beta.vaults.credentials.create(
    vault_id=vault.id,
    display_name="Linear API key",
    auth={
        "type": "static_bearer",
        "mcp_server_url": "https://mcp.linear.app/mcp",
        "token": "lin_api_your_linear_key",
    },
)
```

Secret values inside `auth` are write-only. That covers `token`, `access_token`, `refresh_token`, `client_secret` and `secret_value`, none of which appears in any API response.